**The shape of a Cookbook notebook, from opening to conclusion**

The cookbook-audit skill in the anthropics/claude-cookbooks repository describes how a notebook should read from start to finish. Its reference point is `style_guide.md`, which Claude is told always to read before an audit because it contains the canonical templates and good/bad examples. The guide covers introductions, prerequisites and setup patterns, core content structure and conclusions. It uses two kinds of learning objective: Terminal Learning Objectives (TLOs) and Enabling Learning Objectives (ELOs).

An introduction opens on the problem being solved, in one or two sentences, and spends another one or two explaining why that problem matters. Between two and four TLOs or ELOs follow as bullet points. The emphasis falls on "value delivered, not machinery built". A single sentence on broader applications may be added but is optional.

In the body, headers break up sections that follow a logical progression, and each section teaches through demonstration. Explanatory text comes before a code block, and an account of what was learned comes after it. The checklist also looks at substance: a cookbook should explain why its approaches work, discuss when to use them, mention limitations and considerations, offer transferable knowledge and select an appropriate model.

The conclusion returns to the learning objectives and maps back to them. It summarizes what was accomplished, suggests how readers can apply the lessons to their own context, and points to next steps or related resources.